Two CI runs that finish together and both publish to the same Claude Enterprise plugin cannot upload simultaneously. The Plugins API allows just one upload or served-version change to be in progress per plugin, so the run that collides is turned away and should try again after a short wait. An upload overlapping with a rollback or promotion meets the same refusal. A client recognizes this conflict by its status, `409`, and by the absence of an `error_code`.